**`claude -p --environment`**

This command creates a Claude Code session on a self-hosted environment (public beta, Team and Enterprise plans) and exits without waiting for Claude's reply:

```bash
claude -p "<prompt>" --environment <environment-id> --output-format json
```

Run it from a git checkout, which lets the CLI auto-detect the repository from the `origin` remote. Adding the optional `--ref <branch>` bases the session's checkout on a named ref. Both `--environment` and `--ref` require Claude Code v2.1.224 or later.